**Microsoft Foundry and Italian documents**

*Hi all, my company standardized on Microsoft Foundry and I've been handed a Claude project that summarizes Italian reports. Is there a special multilingual model in Foundry, or a particular API I'm meant to use?*

Use the Messages API with whichever Claude model suits the job. On Microsoft Foundry, multilingual support is Available for all Claude models through the Messages API, and it is always on.

The Messages API is also the only API listed for multilingual support on Microsoft Foundry. Managed Agents has no such listing there. It appears for the Claude API, Claude Platform on AWS, and Claude Models on Google Cloud (Anthropic managed).

For the summaries, name the input and output languages in your prompt, which improves reliability.